An engineer at a freight company has Claude Opus 5 draft loading plans for trucks. The early prototype skipped reasoning before answering. Now the plans involve harder constraints, and he wants to push the model to its highest effort setting without his Claude API requests being rejected.

Adaptive thinking is the mode that fits. On Claude Opus 5, Claude Sonnet 5.5 and Claude Haiku 5.5, `xhigh` and `max` effort aren't accepted while thinking is off, and such a request returns a 400 `invalid_request_error`. To reach those levels, he stops turning thinking off. He can either leave out the `thinking` parameter entirely or name the adaptive type explicitly, as in these request fields:

```json
{
  "model": "claude-opus-5",
  "thinking": {"type": "adaptive"},
  "output_config": {"effort": "max"}
}
```

Setting `output_config.effort` to `xhigh` works with adaptive thinking in the same way.